A developer at a meal-kit delivery service is wiring up a build job that will roll out Claude's Slack channel settings from Terraform files. She needs to know what credential the job requires and where to put it.

For Claude Tag, Anthropic's Terraform provider uses an Enterprise Admin API key. The provider picks it up from the `ANTHROPIC_API_KEY` environment variable, so she sets that variable in the job's environment.

Scopes, the permissions attached to the key, decide what the job can do:

* `read:claude_tag` is required in every case.
* `write:claude_tag` is needed as well to apply changes.

Because her job runs `terraform apply` to change settings, its key must carry both scopes. The Claude Tag API that the provider calls is in beta and is open to Claude Enterprise organizations only.